A data engineer is walking through a long, paginated list of results from the Claude API in Rust. She wants to read items one at a time and stop early once she finds her match, and she wonders whether stopping needs a special call.

In the Anthropic Rust SDK (anthropics/anthropic-sdk-rust), CLAUDE.md sets one convention for all streams, and it counts `auto_pager()` and `pages()` among them. A stream is read with:

```rust
try_next().await?
```

These values are `Stream`s too, so they can be read either way. For stopping early, the rule is short: dropping a stream cancels it. Once she has her match, she can drop the stream or let it go out of scope, and that cancels it.